Each microservice behind an escape-room booking site carries its own copy of a hand-written check that refuses to call Claude unless the machine is on a known network. The copies have drifted apart, and a thief holding a key would skip them anyway.

IP allowlisting (beta) moves that check to Anthropic's side. It is a single list of IP ranges covering the entire organization. For every covered request, Anthropic compares the request's public IP address with the list and denies it when the address isn't allowed. The entries must be the addresses that traffic leaves the network from, such as `203.0.113.0/24`, not private ranges such as `10.0.0.0/8`.

An organization admin or owner creates the list in settings; in a Claude Enterprise organization, that is an owner or primary owner. To update the list from the site's own deployment tooling, the team uses the Admin API.